**Setting up a first customer and the checkbox isn't there**

While onboarding your very first Enterprise Frontier Safeguards (EFS) customer, you may have no user profiles yet, and that hides one option in the Claude Console. Until one profile or more exists, the Console doesn't show **Use this workspace exclusively for one of your customers**. Make the profile for that customer and look again. The Anthropic account team is the next contact if the option still fails to appear.